Readers trained in pharma development or biostatistics already know their field's vocabulary, so a report aimed at them can use it unexplained. Estimand, co-primary, alpha allocation, attenuation, winner's curse, mixture prior and conditional power fall in that group. So do responder difference in percentage points, non-responder imputation, Monte Carlo interval, MMRM, retrieved-dropout imputation and tipping-point analysis. What stays out is the private vocabulary of the model itself. Claude receives this terminology rule from the style guide of Anthropic's Clinical Trial Forecast skill in the anthropics/life-sciences repository.